**Why claude-code-action workflows pass a flag that is already the default**

An explicit `--permission-mode auto` is visible to the workflow hardening check of anthropics/claude-code-action, and it keeps the repository's workflows from being weakened if the default ever changes. For those two reasons they pass it even though auto mode is how sessions start by default. That default has exceptions: `allowed_bots`, `allowed_non_write_users`, `path_to_claude_code_executable`, a custom `ANTHROPIC_BASE_URL`, or a `settings` input that is a file path or that sets a base URL or another mode. Claude Code Action keeps this default in `src/modes/permission-mode.ts`.